**Can EFS go on the organization that already carries PHI?**

*Our Claude Platform organization serves every customer today, and part of that traffic contains PHI. I assumed we'd just add EFS to it and carry on. Correct?*

No. Protected health information (PHI) has to stay out of Enterprise Frontier Safeguards (EFS), and the way to keep it out is to run your customers' traffic through two organizations. The organization you have now keeps carrying the traffic that includes PHI, and it doesn't get EFS. A second organization carries the traffic without PHI. Accept the terms first, then set up EFS and onboard your customers in that second organization. The second organization is set to **Customer use** and is separate from your internal organization.